`slack_channels.update` changes a Slack channel's Claude Tag settings. It takes the channel's `slch_` ID and only the settings that should change. This Python request to the Claude Tag API (beta, Claude Enterprise only) sets `enabled` to false, which turns Claude off and leaves the other settings as they are. C# and Go name the field `Enabled`.

```python
client = anthropic.Anthropic()

channel = client.beta.organization.claude_tag.slack_channels.update(
    "slch_011CZkZmRt4vNq8sHbYw2KdX",
    settings={"enabled": False},
)

print(channel.settings.enabled)
```